A vendor of appointment software for hair salons has written its quality criteria for a rival-pricing report as a Markdown list, stored in a string constant. The developer needs to know where that string goes so the agent's work is judged by it.

Claude Managed Agents accepts it as the rubric of an outcome, a deliverable that the harness grades while the agent revises. In the TypeScript SDK, the string is wrapped in an object of `type: "text"`, and the event goes in the `events` array:

```typescript
const STARTER_RUBRIC = `# Report rubric
- Every claim cites a source URL
`;

await client.beta.sessions.events.send(session.id, {
  events: [{
    type: "user.define_outcome",
    description: "Write a competitor-pricing report as report.md",
    rubric: { type: "text", content: STARTER_RUBRIC },
  }],
});
```

`description` names the deliverable, and `rubric` holds the criteria. This event replaces `user.message` as the kickoff; the two are never both sent.